**What's the difference between a vault and a credential?**

*I'm just starting with Managed Agents and keep seeing both words. Aren't they the same thing?*

They are two levels of one structure. A vault is the per-user container, and credentials live under it. Each credential pairs two things: the URL of an MCP (Model Context Protocol) server, and the token that the agent uses when it calls that server. For example, a credential for the GitHub Copilot MCP server pairs `https://api.githubcopilot.com/mcp/` with a GitHub token. The Python SDK mirrors the nesting: you create the container with `client.beta.vaults.create`, then add a credential to it with `client.beta.vaults.credentials.create`, passing the vault's ID as `vault_id`.